**Q: What's the first check the S&P Global funding-digest skill runs before pulling funding rounds?**

Rule 0 of the funding-digest skill, in the S&P Global plugin of Anthropic's anthropics/financial-services repository, is to pre-validate. Every identifier goes through the tool `get_info_from_identifiers` before any funding tool is called. All candidates are batched into a single call, since the skill says this tool handles large batches well, and they are triaged before the work proceeds. Two things are checked in the response: whether each identifier resolved at all, and what its `status` field says. The skill calls this the cheapest and most reliable way to catch problems early, and it claims that this one step prevents the majority of empty-result issues.